**Design note: a delete action for Claude Tag Bundle Domains in an admin tool**

Our admin tool needs a button that removes a Bundle Domain, the entry under a Claude Tag Bundle that allows or blocks requests. The button will call the beta Claude API method Delete Bundle Domain, `DELETE /v1/organizations/claude_tag/bundles/{bundle_id}/domains/{domain_id}`.

**Confirmation wording.** The dialog should describe the real effect of the call. After deletion, the requests that the Bundle Domain allowed or blocked are decided by whatever else covers them. The dialog therefore avoids promising that the requests become allowed or become blocked, and it asks the administrator to consider the remaining coverage before confirming.

**Error display.** We key messages on the error code instead of the status, because eight method-specific codes share three statuses:

| Status | Codes |
|---|---|
| 400 | `bundle_attachment_not_supported`, `bundle_on_call`, `domain_read_only` |
| 403 | `api_key_scope_missing`, `claude_tag_writes_not_enabled`, `compliance_configuration_restricted`, `organization_level_scoped_api_key_required` |
| 409 | `slack_channel_set_up_settings_conflict` |

Status 409 is the only one of the three that maps to a single code. A 400 could be any of three codes and a 403 any of four, so the tool prints the exact code string next to the status. For `domain_read_only` it adds the sentence "The Bundle Domain is read-only."

**Fallback.** Any failure outside the table gets a generic message that includes the HTTP status, since the method can also return the Claude API's general HTTP errors.